Setup is finished, and a privacy program manager wants a quick check on whether the interview captured how her team sorts new uses of data. She has one real processing activity on her desk to try.

Anthropic's privacy-legal plugin, part of the claude-for-legal repository, has a triage command for this:

```
/privacy-legal:use-case-triage
```

It sorts a processing activity into one of three outcomes: a PIA (privacy impact assessment), a mandatory GDPR DPIA (data protection impact assessment), or proceed. It also surfaces conflicts between the activity and the company's privacy policy.

The plugin's cold-start-interview skill, which runs first-time setup, has Claude suggest this as the first task, run on one real processing activity. Its stated reason is that triage is "the fastest way to see whether your playbook is capturing the right cuts." The user can instead describe what's on her plate and let Claude pick.